**What should I put in `error` when a download fails in my browser driver?**

*My habit is to pass the exception message along. Fine for Claude's browser toolset?*

Use a fixed phrase there instead. In a driver for the beta browser toolset of the Anthropic Python or TypeScript SDK, a failed download is reported as a `download_failed` state change with an `error` value that you write. Exception text is a poor choice for that value, because it may include the file's path or the URL involved. Write a constant string of your own, for example `"download failed"`, and don't build it from the exception you caught. That way neither the path nor the URL gets into `error` by way of the exception message.